**MCP server plugins and code intelligence plugins in Claude Code**

A Claude Code plugin that provides MCP servers is treated, for prompt caching, like a directly connected MCP server: enabling or disabling it follows the rules for connecting or removing a server. When tool search defers MCP tools, which is the default on supported models, the change leaves already cached content alone. When tools load upfront, adding a tool definition invalidates the cache, and so does removing one on purpose. A code intelligence plugin is a separate type, and enabling one gives Claude the LSP tool.